**The testdino-manual-tests skill: scope, tools and filters**

TestDino connects Playwright, CI/CD and AI coding agents to a team's test data through the TestDino MCP server, which exposes tools that an agent can call. The TestDino plugin in the anthropics/claude-plugins-community GitHub repository includes a skill named `testdino-manual-tests`, a set of written instructions that tells Claude when and how to use one group of those tools.

The skill applies when a user wants to create, update or browse manual QA test cases and the suites that hold them. It draws a boundary at execution: manual execution runs are a separate workflow, and they should use TestDino's manual-run tools instead.

Six tools fall within the skill. Three are for finding and inspecting:

- `list_manual_test_suites`
- `list_manual_test_cases`
- `get_manual_test_case`

The other three are for edits:

- `create_manual_test_case`
- `update_manual_test_case`
- `create_manual_test_suite`

Counted by object, four of the six tools work on cases and two work on suites.

For browsing, the skill names eleven common filters, which it takes from the TestDino docs. They are search, suite, status, priority, severity, type, layer, behavior, automation status, tags and flaky flag. A user who asks to see the manual cases in one suite at a given priority is combining two of them, suite and priority, and the request is within the skill because it browses cases and does not execute them.